**Q: Am I right that the records of the single-agent-loop-kit support-desk example run were touched up after the run finished? I can't find any measured results in the write-up.**

Yes, two edits were made after the 2026-10-08 run. First, the made-up retailer had a different name at the time, and that name was replaced with Tamberwick Home everywhere, including inside the results, the traces and the diff. Second, the measured results and the findings drawn from them were removed from the write-up and from `plan/PLAN.md`, which explains why you see none there.

According to the README in `examples/support-desk/example-run/` of `anthropics/single-agent-loop-kit`, nothing else in the records was changed and nothing was rerun. The kit's `compare.py` script still prints the results from the recorded logs.